A screenwriting tool sends whole scripts to the model for continuity notes. Back on Claude Haiku 4.5, the developer measured a typical bundle of script and notes at about 80K tokens and hard-coded that figure in the cost forecast. Now the tool is moving to Claude Haiku 5.5, with the scripts unchanged.

The old measurement no longer holds. A tokenizer is what splits text into the tokens that are counted and priced, and Claude Haiku 5.5 uses a newer one that counts the same text as about 30% more tokens. An 80K-token bundle becomes roughly 104K.

That shift matters because Claude Haiku 5.5 costs $0.10 / $0.50 per MTok (million tokens, input / output) for prompts of 100K tokens or fewer and $0.50 / $2.50 above that. The developer re-measures real scripts on Claude Haiku 5.5 and updates every hard-coded token limit and estimate.